**If I pin my cloud role to one Claude Tag subject, only that one Slack channel can assume it, right?**

Not always. A subject is the `sub` claim in a Claude Tag identity token, and it names an agent. Some agents are shared by several Slack channels, so a rule pinned to such a subject also accepts tokens from those other channels.

The channel's page in the console flags a shared subject with the message "Roles that trust this sub value are open to other channels too". That warning only helps when you copy the value from the console. A subject you read from received tokens or from logs can be shared in the same way, and no such message comes with it.